# How to sign in to a site in Claude's built-in browser

The built-in browser is a browser panel in Claude Desktop where Claude visits pages, clicks, and fills in forms beside your conversation. It is separate from your own browser, so Claude doesn't see the logins you have there unless you choose to import them. A task on a site you haven't imported or signed in to may therefore reach a login page.

1. **Watch for the secure sign-in form.** Claude may show one when a site asks you to sign in. It needs Claude Desktop on macOS or Windows, and some sites and organizations don't have it.
2. **Read the address on the form.** Confirm that it's the site you expect, then enter your details or decline.
3. **Let the browser fill in the site.** The form is designed to keep your password out of your conversation with Claude.
4. **Handle a one-time code the same way.** If the site then asks for a one-time sign-in code, Claude can show a secure form designed to keep the code you type out of the chat. Check the site it names, and enter or approve a code only if you asked for it. Some sites require you to type the code yourself.

**If no form appears,** sign in on the site directly. Never type your password into the chat.

Two limits apply. The form doesn't remove every risk: a site that displays what you entered may let Claude read it. And after you sign in, Claude can act as you on that site.